Computer use is in beta on Claude Team and Enterprise plans. It stays off until the organization turns it on, and some compliance settings rule it out. On those two plans, computer use works in chats in the unified Claude experience (which brings Chat and Claude Cowork together) and in Claude Code. It does not work in tasks started with the "Cowork" option.